**Questions and answers: starting the Claude Agent SDK research agent on sandbox and container providers**

The agent here is the Claude Cookbook's Python research agent, built with the Claude Agent SDK and packaged by `hosting/Dockerfile`. It listens on port 8000 and needs storage mounted at `/data` to persist sessions.

**Which provider is set up through a config file and a class?**
Cloudflare Containers. `wrangler.toml` points at `hosting/Dockerfile`, and the class sets the port:

```js
export class Agent extends Container { defaultPort = 8000 }
```

**How is the server started on Vercel Sandbox?**
Create the sandbox with the image and port, then run the entrypoint detached. The command and its argument are separate fields:

```js
import { Sandbox } from "@vercel/sandbox";
const sbx = await Sandbox.create({ image: "research-agent", ports: [8000] });
await sbx.runCommand({ cmd: "./hosting/entrypoint.sh", args: ["serve"], detached: true });
```

**E2B also has a `Sandbox` class. Is the call the same?**
No. In Python, E2B's `Sandbox` takes a template built from the Dockerfile, the command is one string with `background=True`, and the URL comes from `get_host`:

```python
from e2b import Sandbox
sbx = Sandbox(template="research-agent")
sbx.commands.run("./hosting/entrypoint.sh serve", background=True)
url = sbx.get_host(8000)
```

**What does Daytona need imported?**
Two names, `Daytona` and `CreateSandboxFromImageParams`. The first creates the sandbox, the second names the image, and `sbx.process.exec` runs the entrypoint:

```python
from daytona import Daytona, CreateSandboxFromImageParams
sbx = Daytona().create(CreateSandboxFromImageParams(image="research-agent"))
sbx.process.exec("./hosting/entrypoint.sh serve")
```